Org reports, Claude Academy's report of an organization's course activity, opens from the avatar menu. Sign in to Academy with the Claude account you use at work, click your avatar in the top right, and choose Org reports. If claude.ai asks you to approve access to reports, approve it. An admin who still can't see the organization's report may have Academy connected to a personal account or to another organization, and should switch accounts.